The Claude Code Setup plugin lives in the folder `plugins/claude-code-setup` of the GitHub repository anthropics/claude-plugins-official. Its job is to analyze a codebase and recommend Claude Code automations tailored to that codebase, including hooks, skills and MCP servers. The repository's `/plugins` folder holds internal plugins that Anthropic develops and maintains, and this plugin's README names Isabella He as its author.